**Check the model before silencing an agent**

Before a developer tells a Claude API agent to stop writing remarks between its tool calls, one question comes first: how does the chosen model return those remarks? The answer differs by model. On some, the between-call notes arrive as thinking blocks, and these are the models that write progress updates. Reading up on the target model is therefore the first step. Testing comes second, since removing commentary saves output tokens but can reduce quality on long tasks, where the notes can help the model keep its direction.